`UserPromptSubmit` hooks in Claude Code run before a skill or custom slash command expands, starting with version 2.1.299. One consequence is that a hook which blocks the prompt now also stops the shell commands embedded in that skill or command. The release made a related change for a skill that declares its own `UserPromptSubmit` hook in its front matter: that hook first runs on the prompt after the one that invokes the skill.